`actor.api_key_id` attributes an access of compliance data to a specific Compliance Access Key or Admin API key. To use it, scope a Compliance API Activity Feed query with this parameter:

```text
activity_types[]=compliance_api_accessed
```

In your client, keep the activities whose `actor.type` is `api_actor` and read `actor.api_key_id` from each one. Coverage is incomplete: most Compliance API calls emit a `compliance_api_accessed` activity, but some leave none, even when they succeed. A gap in the results does not show that nobody queried the data.